Anouk, a site reliability engineer at a ticketing startup, built a dashboard that expects exactly one token ID per Claude session every five minutes. During a busy afternoon the chart shows several different IDs within the same few minutes, and she wonders whether token reuse has broken.

Nothing has broken. In Claude Tag's federated agent access, Claude reuses a token for a session's requests to the same gateway for about five minutes, so the same `jti` (the token ID claim) appears on many requests. A busy session, however, can use many tokens at the same time. A gateway therefore sees repeated `jti` values and new ones within the same window. Anouk drops the one-ID-per-session assumption from her dashboard and treats both patterns as expected traffic.